Claude Opus 5.6 and Claude Sonnet 5.6 each have a tool use system prompt of 285 tokens, while Claude Opus 5.5 and Claude Sonnet 5.5 each have one of 286 tokens. This prompt is the special system prompt that the Claude API includes automatically to enable tool use. The figures hold when the request provides at least one tool and `tool_choice` is `auto` or `none`. They exclude the tokens for tool definitions and for `tool_use` and `tool_result` blocks.